Four areas of state and local engineering are where Anthropic places its agentic coding tool, Claude Code: comprehension and documentation of legacy systems, generation of tests, safe targeted changes, and delivery of new services. For agencies that want to scale beyond pilots, Anthropic says that terminal-based, repo-local deployment can help, meaning the tool runs in a terminal and acts on the developer's repository. These topics, along with how to get started, are the stated learning points of the on-demand webinar "Claude Code for State and Local Governments."